One month is the window that Zoom's recordings list returns on each call, so collecting recordings over a longer period means requesting them one month at a time. The recordings in question are discovery and sales calls, limited to meetings the owner hosted or attended and accessed read-only, and they are added to the activity log in the fourth step of the chain. Those are the terms on which the grow-pipeline skill, part of Anthropic's Small Business plugin, uses Zoom.